**Federation rule workspace endpoints (Claude API)**

Add Federation Rule Workspace, List Federation Rule Workspaces and Remove Federation Rule Workspace manage the workspaces of a federation rule in the Claude API. Add and List use one path, and Remove also names the workspace by `workspace_id`:

```
POST   /v1/organizations/federation_rules/{federation_rule_id}/workspaces
GET    /v1/organizations/federation_rules/{federation_rule_id}/workspaces
DELETE /v1/organizations/federation_rules/{federation_rule_id}/workspaces/{workspace_id}
```

These operations require an OAuth access token with the `org:admin` scope and do not accept Admin API keys.